**What is Adspirer Marketing Analytics & Attribution? I saw it in the Claude marketplace.**

Adspirer Marketing Analytics & Attribution is a plugin in the Claude marketplace, and its listing describes it as a read-only marketing analytics agent. It brings reporting and attribution (working out which channel deserves credit for a conversion) together across the channels a business advertises on. The answers come in conversation: a marketer asks what happened and why, and does not have to piece the picture together from dashboards. Read-only means that the plugin looks at advertising and analytics data and analyzes it without changing anything in the accounts.